**What's the minimum to get a Claude client for Amazon Bedrock working in Rust?**

Two steps are needed with the Claude API Rust SDK. First, enable the `bedrock` Cargo feature on the `anthropic` crate:

```bash
cargo add anthropic --features bedrock
```

Next, build a client from a Bedrock module in `anthropic::platforms`. This example uses the `bedrock_mantle` module in the `us-east-1` region:

```rust
let client = anthropic::platforms::bedrock_mantle::ClientBuilder::from_env()
    .region("us-east-1")
    .build()?;
```

`ClientBuilder::from_env()` finds your default AWS credentials. Check your model before settling on this module: models that are on `bedrock-runtime` only, such as Claude Opus 5.6, need the `bedrock` module instead of `bedrock_mantle`.